`meta-lead-ads` both reviews and builds Meta lead ads, the ads that use instant forms. It looks at cost per lead by ad and by form, weighs form type and questions against lead quality, and examines how leads reach the CRM (customer relationship management system) and how fast. The skill is included in Meta Ads Skills by PaidSync.ai, a Claude marketplace plugin for Facebook and Instagram ads.